**What can invalidate a saved pagination cursor for a service account's workspace list?**

Three events can. The `page` cursor of List Workspaces For Service Account (`GET /v1/organizations/service_accounts/{service_account_id}/workspaces`, a beta organization endpoint of the Claude API) is the opaque `next_page` value from an earlier response, and it has to match an active membership. It stops matching when that membership is removed, when the workspace is deleted, or when the service account is archived. After any of these, sending the cursor returns a 400 invalid-request error, and you recover by restarting pagination from the first page.